**Tool crashed with no output. Can I send `status: "failed"` with empty content?**

No. In the Claude API, a `tool_result` with `status: "failed"` marks a call that ended with an error, and its `content` has to be text and has to be non-empty. The same rule governs `is_error: true`, which means the same thing as `failed`. When your tool dies silently, write a short message yourself:

```json
{
  "type": "tool_result",
  "tool_use_id": "toolu_01",
  "content": "Job 12 exited with no output.",
  "status": "failed"
}
```

Leave `is_error` off this block, because one block can't hold both fields.